A chess tutoring site puts a "can reason step by step" badge next to some Claude models. The developer's logic is that a model able to switch reasoning off must be able to reason, so the badge appears whenever the Models API reports `thinking.types.disabled.supported` as `true`.

That inference fails in both directions. The field only reports whether a model accepts `thinking: {type: "disabled"}`, the setting that turns thinking off. It is `true` on a model that doesn't support thinking at all, so such a model would wrongly earn the badge. It is `false` when a model rejects `"disabled"` with a 400 error. Claude Sonnet 5.5 reports `false` here, while reporting `thinking.types.between_tools.supported` as `true`, meaning it accepts the setting that turns off up-front thinking.

The site should use this field only to decide whether `"disabled"` can be sent, and drop it from the badge logic.